**Q: A reviewer flagged `cost_row.group.actor.user_id` in my Python loop over Claude Enterprise cost rows. What's the safer way to write it?**

Assign the actor to a variable first, and read the user ID only after two checks: the actor isn't `None`, and its type is `"user_actor"`. For rows from the Usage and Cost Analytics API grouped by actor, the loop looks like this:

```python
client = anthropic.Anthropic()

cost_rows = client.beta.organization.analytics.cost.list(
    starting_at="2026-06-01T00:00:00Z",
    actor_types=["user_actor"],
    group_by=["actor"],
    limit=1000,
)

for cost_row in cost_rows:
    actor = cost_row.group.actor
    if actor is not None and actor.type == "user_actor":
        print(f"{actor.user_id}: {cost_row.cost.amount}")
```

The guard stays in place even though the request passes `actor_types=["user_actor"]`. Inside it, `actor.user_id` names the member and `cost_row.cost.amount` holds the spend in minor units, such as cents.